Ingrid administers a Claude apps gateway for a logistics firm. Some developers have `CLAUDE_CODE_ATTRIBUTION_HEADER=0` in their shells, and she worries that their spend labels won't arrive. She also notices that the labels are group names such as `routing-team`, which look nothing like claude.ai Project IDs.

Neither is a problem. In a gateway session, the gateway receives the value of Claude Code's `attributionProject` setting even when `CLAUDE_CODE_ATTRIBUTION_HEADER` is `0`. The gateway removes the value before it forwards the request. Claude Code also skips the Project ID check in a gateway session, so a group name doesn't have to look like a UUID.

On a gateway, `attributionProject` names one of the user's identity provider (IdP) groups so that spend is logged under that billing group. This depends on the administrator setting `admin.billing_group_tag`, and on v2.1.327 or later on both the gateway and the developer's machine.